The Meeting SDK Web preflight runbook in the Zoom plugin for Claude gives an order for choosing the meeting interface: "Choose default/full UI first, then move to custom UI after stable join/start." Join and start refer to joining or starting a meeting or webinar through the SDK. The advice appears under the runbook's first check, which confirms the integration surface of a Zoom Meeting SDK Web app.